Priya runs IT for a logistics company that has just set up Claude Tag, which lets people work with Claude in Slack. Before she approves connecting the shipment-tracking API, the firewall team asks her two questions: where will the calls come from, and what kind of traffic will they be?

Her company's sessions run in an Anthropic-hosted environment, so both answers are fixed. Claude Tag reaches the company's services from Anthropic's published outbound IP addresses, because requests from Claude originate in Anthropic's network. The traffic is HTTP and HTTPS only; no other protocol is carried. Priya can tell the firewall team to expect web requests from the addresses on Anthropic's list. The answer about source addresses would differ behind a self-hosted Agent Proxy, where the requests that the proxy forwards come from the company's own network.